Facing a budget cut, the finance manager of a furniture startup asks whether the company can let an old patent and a spare domain name go, and hopes Claude will simply say yes or no. The portfolio skill (`/ip-legal:portfolio`) in the ip-legal plugin of Anthropic's claude-for-legal repository is written not to give that verdict.

The skill does not decide whether to renew an asset. It treats renewal as a business call that turns on questions such as whether a mark is still in use, whether a patent is still valuable, and whether a domain still matters. What it contributes is the deadline and the cost. With those in hand, the finance manager can take the question to the people the skill leaves it to: the business and the attorney decide whether to renew.